# Decision Guide: Which Version Number to Bump

An author maintaining a marketplace slash command for Claude Code can choose a version number with the strategy in `marketplace-considerations.md`, a reference file of the plugin-dev plugin's command-development skill in the anthropics/claude-plugins-official repository. The choice depends on what the change does.

**Is it a breaking change?** Release a major version, written X.0.0. Document all breaking changes, provide a migration guide and support the old version briefly. The suggested schedule puts major versions at annual intervals or as needed.

**Does it add a feature while staying backward compatible?** Release a minor version, written x.Y.0. Announce the new features and update the examples. Minor versions are suggested monthly.

**Is it a bug fix with no user-facing changes?** Release a patch, written x.y.Z. Update the changelog and give security fixes priority. Patches go out as needed.

Whichever type applies, two categories of the reference's pre-release checklist are worth revisiting. Distribution asks that the version number be set and the changelog updated, and also that no paths be hardcoded, dependencies be documented and configuration options be clear. User Experience asks for a clear description, helpful error messages, examples, a good first-run experience and complete documentation. Its examples item lines up with the rule for minor releases, which calls for refreshed examples whenever features are added.